Some session transcripts stay on disk after Claude Code's retention period has passed because the cleanup sweep keeps them under the Claude Desktop and Cowork rule. The `claude_code.retention_sweep` OpenTelemetry event leaves them out of `files_past_cutoff`, its tally of overdue files that couldn't be deleted, and counts them separately. From Claude Code v2.1.248 onward, that separate count is reported in `transcripts_exempted_desktop`.